A freelance consultant is closing out a client engagement from a terminal and has one MCP tunnel left to retire. He does not want to write a program for a single request, and he is unsure what to put in the request body.

A curl call to the Archive Tunnel endpoint of the Claude API is enough, and the body stays empty. With the tunnel's `tnl_...` ID in `TUNNEL_ID` and his key in `ANTHROPIC_API_KEY`, he runs:

```bash
curl https://api.anthropic.com/v1/tunnels/$TUNNEL_ID/archive \
    -X POST \
    -H 'Content-Length: 0' \
    -H 'anthropic-version: 2026-10-21' \
    -H 'anthropic-beta: mcp-tunnels-2026-06-22' \
    -H "Authorization: Bearer $ANTHROPIC_API_KEY"
```

The `Content-Length: 0` header marks the empty POST. The beta header is required by the Tunnels API, which is in research preview and may change without a deprecation period. Archival is irreversible, so he gets the client's approval first.